A bakery chain is adding three automated jobs around its Claude-powered ordering assistant: one answers customers, one manages organization members, and one reads flagged messages. The engineer has to decide what kind of account each job acts as.

With Workload Identity Federation, a job trades its identity provider's JWT for a short-lived Anthropic token, and the federation rule names the service account that the token acts as. Every service account has an `organization_role` of either `developer` or `admin`. That role determines which OAuth scopes a rule targeting the account can grant.

The member-management job needs a rule with `org:admin`, which must target a service account with `organization_role=admin`. The flagged-message job needs `flagged_messages:read`, and its service account also needs the `admin` role. For the customer-facing job, a workspace scope such as `workspace:inference` covers calls to the Messages API.